# Decision guide: attach a file to a Claude chat or add it to a project?

A file can go to one of two places in Claude. It can be uploaded to an individual chat, or it can be uploaded to a project's Files section, where it stays available as a persistent reference across conversations. The project figures here apply to classic projects; the new version of projects has different limits.

| | Individual chat | Classic project |
|---|---|---|
| Largest single file | 500MB (may be 30MB or lower if an Enterprise organization checks file uploads) | 30MB |
| Number of files | 20 per chat | 2000 stored in original format |

**Will several conversations need the file?** Use the project's Files section, since persistent reference is its purpose.

**Is the file bigger than 30MB?** A classic project won't take it. A chat can, up to 500MB, unless Enterprise upload checking has lowered your limit.

**Are there more than 20 files?** That exceeds one chat. A classic project holds up to 2000 files kept in their original format, such as PDFs and images. Pasted text, files converted to text, and files synced from Google Drive or GitHub are left out of that count.

**How much storage does the collection need?** A classic project stores up to 10GB in total, and copies that Claude creates, such as thumbnails, use part of that space.

**How will the content be read?** Files in a classic project are handled by text extraction only, with multimodal PDFs as the exception. Additional token limits may also apply, depending on how long the extracted content is.